**Breakouts (Part 2)**

The breakouts are Part 2 of the Agent SDK Workshop, the `anthropics/agent-sdk-workshop` materials for the Claude Agent SDK for Python. In a breakout, a participant picks a use case and assembles an agent for it. The available parts are a library of 19 pre-built tools in 6 categories, along with 6 sub-agents. Each breakout has its own `config.py`, where the participant picks which components to enable and writes the system prompt.